Suppose an application on Claude in Microsoft Foundry uses Claude Mythos 5.2 and needs its output generated more quickly. No request parameter is added. The application points its requests at a deployment of a different model ID and leaves `speed` out, since the deployment fixes the speed. That ID is `claude-mythos-5-2-fast`. The matching fast mode IDs are `claude-opus-5-5-fast` for Claude Opus 5.5 and `claude-fable-5-2-fast` for Claude Fable 5.2.